A help-desk technician gets a ticket from an employee whose Claude Code does not seem to have loaded the company's policy. The usual advice of signing out and back in has not helped, and nobody knows where the failure lies.

Claude Code 2.1.261, released September 4, 2026, added an "Organization policy" line to `/status` and to `claude doctor`. The line says why the organization's policy could not be loaded, for example a proxy that does not pass the endpoint through. The technician asks the employee to run either command and read that line. The same release changed the message for a Claude apps gateway 403 on the managed settings load, at startup or after `/login`. It began saying that Claude Code may not be enabled for the organization, instead of advising a new sign-in.